The marketing-campaigns skill in anthropics/commerce-agents reads a campaign's return according to its shape. For acquisition, return is attributed revenue against spend. For a retention send, it is what the audience did afterwards against its usual rate. When the numbers hold no such baseline, the skill tells Claude to say that the send's effect cannot be separated from what the audience would have done anyway.